Isabella He of Anthropic is the author credited for a plugin that audits the quality of CLAUDE.md files, captures session learnings and keeps project memory current. Her plugin pairs the `claude-md-improver` skill with the `/revise-claude-md` command and is published in Anthropic's `claude-plugins-official` repository on GitHub, where it is called the CLAUDE.md Management Plugin.